**I inherited a Claude Managed Agents setup, and the token charges run about 10 percent above list price. The agent config has `model.inference_geo` set to `"us"`. Could that be why?**

Yes, that setting accounts for it. Pinning an agent's `model.inference_geo` to `"us"` applies the data residency multiplier: tokens consumed by sessions running that agent are billed at 1.1x the standard rates. It is the same multiplier the Messages API charges for US-only inference.

On Claude Opus 5.6, whose standard base input rate is $4 USD per million tokens, 1.1x gives $4.40, and the $20 output rate becomes $22. These figures are for Anthropic's rates; on Amazon Bedrock, AWS bills Claude Managed Agents sessions instead.